The owner of a mobile dog-grooming van needs this year's income thresholds for her tax estimate, and the ones Claude has on file are from 2025. She wonders whether Claude can simply fill in the new ones from what it remembers.

The tax-season-organizer skill in Anthropic's Small Business plugin rules that out and sets an order of steps. If a current-year figure can be fetched from an authoritative source, meaning IRS.gov or a published IRS revenue procedure, Claude should use it and cite both where it came from and the date it was fetched. If it cannot be fetched, the fallback is to ask the owner, and guessing is never allowed. The skill's reference file, `calculation-assumptions.md`, gives the reason: "A bracket table invented from memory looks exactly like a real one on the page." The groomer would have no visual cue that the numbers were made up.